**Triggers in `.github/workflows/agent-evals.yml`**

`.github/workflows/agent-evals.yml` is the example GitHub Actions workflow in Claude Academy's AI-native SDLC playbook, and it runs a Claude Code eval suite (graded tasks) non-interactively in CI. It has two triggers: pull requests that touch the listed paths, and a nightly schedule.

```yaml
name: Agent evals
on:
  pull_request:
    paths: ['CLAUDE.md', '.claude/**', 'evals/**']
  schedule:
    - cron: '0 2 * * *'
```

The suite should run on any change to CLAUDE.md, skills, or hooks, since that configuration steers the agent and deserves the regression testing that code gets.